**Mounting a public GitHub repository in a Managed Agents session**

A developer who wants a public GitHub repository mounted in a Managed Agents session gained support for doing so without an `authorization_token` on 2026-09-10, in the Anthropic Python SDK. Auto mode tool permissions for Managed Agents arrived on that date too. Both additions were part of version 1.5.0.